**Bracketed IPv6 literals in Claude Code sandbox domain lists**

IPv6 literals in the sandbox's network domain lists became bracketed in Claude Code 2.1.229 (August 12, 2026). An address with a port is written like this:

```
[::1]:443
```

Ambiguous spellings are enforced fail-closed, and the `/doctor` command flags them so that they can be found.